`ZoomMtg is not defined` is the symptom of the Zoom Meeting SDK for Web failing to load from the CDN. The Zoom plugin's troubleshooting guide, in Anthropic's knowledge-work-plugins repository, traces it to scripts loaded in the wrong order. Five vendor libraries must come first and the SDK itself last, in exactly this sequence:

```html
<script src="https://source.zoom.us/{VERSION}/lib/vendor/react.min.js"></script>
<script src="https://source.zoom.us/{VERSION}/lib/vendor/react-dom.min.js"></script>
<script src="https://source.zoom.us/{VERSION}/lib/vendor/redux.min.js"></script>
<script src="https://source.zoom.us/{VERSION}/lib/vendor/redux-thunk.min.js"></script>
<script src="https://source.zoom.us/{VERSION}/lib/vendor/lodash.min.js"></script>
<script src="https://source.zoom.us/zoom-meeting-{VERSION}.min.js"></script>
```